A nightly cleanup at a photo-printing service wipes the working directory, and with it the signed summary that the log checker downloaded the day before. The developer assumed he could ask the API for an older one by date. No such request exists.

That summary is a checkpoint of the Access Transparency transparency log (beta): a signed statement committing to every entry so far, including the tree size. The Compliance API never serves historical checkpoints. A verifier has to keep the ones it is served, in storage that survives cleanup.

A kept checkpoint is what makes a later comparison possible. Pass its tree size as `from`:

`GET /v1/compliance/transparency_log/consistency?from={size}`

The response contains a consistency proof, which always extends to the latest published checkpoint. Verifying it shows that the current log still holds everything the kept checkpoint covered, unchanged and in the same order.